**Only three subagents are doing anything right now, so my all-day Claude Managed Agents session is nowhere near the 25 limit. Correct?**

Not necessarily, because the limit isn't about concurrency. A multiagent session (beta) allows at most 25 child threads, the separate conversation streams that subagents run in, and idle threads are counted alongside busy ones. If your coordinator spawned 22 subagents this morning that have since reported back and gone quiet, those 22 plus your three active ones put you at the cap.

Threads stay around because they're persistent: the coordinator can send a follow-up to an earlier subagent, which retains its prior turns. To make room for more spawns in a long-running session, archive the threads whose work is finished.